# Troubleshooting Claude Code: "Could not resolve authentication method"

**Symptom.** A Claude Code session fails with this text:

```text
Could not resolve authentication method. Expected one of apiKey, authToken, credentials, config, or profile to be set. Or for one of the "X-Api-Key" or "Authorization" headers to be explicitly omitted
```

**Meaning.** The session got as far as the API client while holding no credential at all.

**Check first.** If an interactive session, a `claude -p` run, or an Agent SDK run displayed `Not logged in`, and the string above appears in its debug log, treat the problem as a "Not logged in" error and apply those fixes, such as running `/login` or confirming that `ANTHROPIC_API_KEY` is exported in the shell that launched `claude`.

**Cause 1: an older version.** Before v2.1.174, a background session that was assigned to an idle, pre-initialized worker could fail this way even though valid credentials were configured. Before v2.1.176, a cloud session that sat idle before being claimed could fail the same way. If the error appears in a background or cloud session and your credentials are already set up, upgrade to v2.1.176 or later, which covers both cases.

**Cause 2: credentials in the wrong environment.** A variable that exists only in your interactive shell isn't enough. Confirm that one of these is set in the environment that launches the worker:

- `ANTHROPIC_API_KEY`
- `CLAUDE_CODE_OAUTH_TOKEN`
- your cloud provider credentials

**Verify.** Open an interactive Claude Code session in that same environment and run `/status`. It shows which credential source resolves there.